To let Claude operate within a favorite piece of software and draw on the context in external tools, a person can use a remote MCP (Model Context Protocol) server that a third-party developer already offers. Another option is to build their own remote MCP server, which can connect with any tool. In both cases the Claude feature bridging Claude and the internet-hosted server is Custom Connectors.